Dev, who handles AWS for a travel agency, sent Claude one test message in the console, got a reply, and is ready to tell agents that it works in Word. One reply is not enough evidence.

The `claude-for-msft-365-install` setup guide for the Claude Office add-in explains that AWS finishes the Marketplace subscription in the background. A first prompt can answer even if the subscription then fails, for example when the account has no valid payment method for AWS Marketplace.

Signed in as an admin with the Marketplace subscription permissions, Dev opens `https://console.aws.amazon.com/bedrock/home?region=<aws_region>`, picks a Claude 4.5+ model from the catalog (Opus 4.7+ or Sonnet 5 for Outlook), submits use-case details if asked, and sends a test prompt in the playground. Fifteen minutes later he sends a second prompt and confirms that it also gets a reply. He repeats this once for each model users should be able to pick.